When Claude Code ran Wei's test suite through its Bash tool, one script found her cloud provider credentials in the environment and talked to her real account instead of the local mock. Her workaround was a wrapper script that unset variables one by one, and she kept missing some.

Claude Code 2.1.83 (March 25, 2026) added an environment variable for this job. `CLAUDE_CODE_SUBPROCESS_ENV_SCRUB=1` stripped Anthropic and cloud provider credentials from the environments of subprocesses, the programs that Claude Code launches. It covered three kinds: the Bash tool, hooks, and MCP stdio servers.

Wei sets the variable when she starts Claude Code:

```bash
CLAUDE_CODE_SUBPROCESS_ENV_SCRUB=1 claude
```

All three kinds of subprocess are affected, so a hook or MCP stdio server that relied on inheriting those credentials from the environment no longer finds them there.